# Log triage: a fallback router that copies the `thinking` field

A service retries failed Claude API calls on a second model and forwards the request body unchanged. Its logs show three kinds of 400 `invalid_request_error`, and each one traces to a `thinking` value that suited the first model but not the second.

## Entry 1

```text
"thinking.type.between_tools" is not supported for this model.
```

The original request was built for Claude Sonnet 5.5, the only model that takes `thinking: {"type": "between_tools"}`. The fallback was Claude Sonnet 5.6, which rejects it as every other model does. The router has to strip `thinking` (`Thinking` in C# and Go) or substitute a value that the fallback accepts.

## Entry 2

```text
adaptive thinking is not supported on this model
```

Here an adaptive request landed on a model that supports only extended thinking, meaning Claude 4.5 or earlier. Such a model needs `thinking: {"type": "enabled", "budget_tokens": N}`, with a number in place of `N`.

## Entry 3

```text
"thinking.type.disabled" is not supported for this model. Use "thinking.type.adaptive" and to minimize thinking, set "output_config.effort" to "low".
```

The fallback model has thinking always on, so it can't honor `"disabled"`. Removing the field lets the call through with adaptive thinking. The caller had disabled thinking to get faster, cheaper replies, so the router should also set `output_config.effort` to `low`. A caller who only wanted thinking text hidden needs nothing more, because always-on models leave it out unless told otherwise.

## The repair

The router now rebuilds `thinking` and `output_config.effort` from the target model's rules on every retry instead of copying them.